# Incident walkthrough: an approved cleanup command deleted the wrong folder

This illustrative incident involves a Claude Managed Agents session in a cloud environment, created with async tools enabled, so the agent kept working while calls waited.

**Sequence**
1. The agent asked to run `rm -rf ./build` through `bash`, which required approval.
2. The reviewer took ten minutes. In that time another script (the agent starts scripts to make tool calls) changed into a different repository.
3. The reviewer allowed the call, and `./build` resolved to the other repository.

**Why the platform permitted it**
- A pending approval stops only its own call. The agent's remaining work continues, and the agent could even have removed the folder some other way before the answer came.
- The confirmation applies to the call's input. It says nothing about files, the working directory or shell variables, which other calls can change during the wait. A call that you allow can also start while an earlier call still waits.
- Every script on a thread shares that thread's shell, so a directory change can carry over across scripts. It can also vanish, because the shell can restart at any time. Neither outcome is safe to assume.

**Changes made**
- Reviewers deny destructive commands whose meaning depends on the current directory or on a variable.
- `always_ask` stays on the tool that performs the deletion. A separate custom tool that asks a person wouldn't hold the work.
- The review found a Developer API key within the agent's reach and removed it. With that key, or a Claude API access token, a script can confirm its own call. Teams with a self-hosted worker were told to keep tool calls away from the worker's AWS or Google Cloud credentials and from the cloud metadata server, which open the same gap.